Because the duty to preserve attaches at reasonable anticipation of litigation, a matter that is only threatened should already be checked for a legal hold. That is the reasoning given for a check covering five statuses, namely threatened, active, discovery, trial and appeal, which raises a flag whenever `legal_hold.issued == false`. The check is the hold gap anomaly rule, and both the rule and its reasoning come from the `/portfolio-status` skill in the litigation-legal plugin of Anthropic's claude-for-legal repository.